**Batching in Claude Code's `telemetry` mod**

Claude Code's `telemetry` mod, the built-in plugin behind `$.telemetry`, sends its queued rows in batches. A batch is one POST to the event-logging ingest, made with the session's own credential, which the mod obtains by calling `$.session.authorize()` and resolves again for each batch. Three things trigger a send: a few seconds passing after the first row was queued, a hundred rows waiting (which sends at once), and the end of the session.